A conference talk left Olga with several Claude feature names scribbled in a notebook and no idea which ones suit her bicycle repair booking service. She is also unsure whether each one is offered where she plans to call Claude.

Both questions are answered in one place. The Claude Platform Features Overview page lists the platform's features, says what each one is for, and states where it is available. Its address is `https://platform.claude.com/docs/en/build-with-claude/overview.md`, and the `.md` ending means that a fetch returns Markdown:

```bash
curl https://platform.claude.com/docs/en/build-with-claude/overview.md
```

Olga goes down her notebook list, matches each name to its stated purpose, and crosses out whatever does not serve a booking flow. For the features that remain, she reads the availability information before designing around them.